Consider an enforced rule in `.claude/approvals.yml` that has a `verdict` and whose `paths` match a changed file, but whose `if` condition is false for this pull request. The rule doesn't apply, since applying needs a true or absent condition. Claude Approvals still treats the file as falling under that rule, unless the condition is one that excludes the repository's visibility. A match, `mode` set to `enforce`, and a `verdict` key are what it takes, and the term for this relation is that the rule covers the file.